**We're a Java and C# shop. What's the privacy field called for us when creating a workspace with an EFS bucket, and should failures auto-retry?**

The Admin API's Create Workspace request takes the same `inference_data_privacy` settings that you'd send to attach a Google Cloud Storage bucket for Enterprise Frontier Safeguards (EFS, in beta). The SDK names differ by language: `inferenceDataPrivacy` in Java and PHP, and `InferenceDataPrivacy` in C# and Go. The settings include `safeguards_storage` of type `external` with your External Storage ID, plus `human_review` of type `disabled`.

Exclude one response from any automatic retry. When the request returns `workspace_created_incomplete`, the workspace already exists, so don't send the create request again.